**Which identifier to give Claude Code on each provider**

Naming a specific model in Claude Code requires the identifier format that your provider uses. On Amazon Bedrock that is an inference profile ID or an ARN. Microsoft Foundry expects a deployment name, Google Cloud's Agent Platform expects a version name, and the Anthropic API expects the full model name. Whichever applies, the value goes in the `model` setting. That same setting also accepts a model alias like `haiku` in place of a provider-specific name.